Priya runs a small robotics startup and keeps switching between her chat with Claude and a separate system where the company tracks its inventions. She wonders whether she can handle the patent work in the same conversation where she already thinks through designs.

Lightbringer, a plugin listed in the Claude marketplace, is built for this. Its listing describes it as patent and invention management for an AI assistant. Priya adds it to Claude and connects her Lightbringer organisation, after which she can work with her intellectual property (IP) directly in the chat. According to the listing, that covers searching her portfolio, drafting, validating and submitting inventions, and collaborating on patent reviews, all without leaving the chat.